Kofi, a freelance web developer, switched off all his Claude Code automation while chasing a bug. An hour later one slash command refuses to run, and the menu that normally lists his handlers displays a message in their place.

The command is `/goal`, and it depends on hooks. Kofi had added this to his settings:

```json
{
  "disableAllHooks": true
}
```

While hooks are disabled with `disableAllHooks`, `/goal` can't run, and the `/hooks` menu shows a notice instead of his hooks. His hooks haven't been deleted. Removing the key from his settings returns it to the default, unset, under which hooks run.

A second setting has the same effect on the command. `/goal` also can't run while `allowManagedHooksOnly` is set. That key lives only in managed settings deployed by an organization, so on a client's managed machine the change would be up to the administrator.